**Getting the old version back after a refactor goes wrong**

A refactoring session changes several lines, and one of the changes turns out to be a mistake. Recovery is possible if the application copied the file before writing to it. That copy should be made ahead of any change, and it should never be skipped for an important file. Developers are encouraged to build this step into their file helpers, the functions that read, write and modify files. Backups of this kind are part of implementing `str_replace_based_edit_tool`, the text editor tool of the Claude API.